What an engineer wants to share about Claude Code determines where it goes. Durable patterns, custom skills and `CLAUDE.md` examples belong on a short team wiki page, kept discoverable by a link in the channel topic. To normalize usage with leads and skip-level managers, one sentence describing one concrete outcome goes in a standup or weekly update. A single line in a pull-request description demonstrates the approach on real code. Prompts and discoveries fit a `#claude-code` or general engineering channel, as a screenshot with one or two sentences. These pairings come from Anthropic's Claude Code champion kit.